Hannah administers Claude Platform for a publishing house. Her translation pipeline signs in through workload identity federation, and she wants to control how much it can do inside the editorial workspace. She is looking for the setting that decides this.

That setting is the service account's `workspace_role`, assigned through the Claude API's beta Create Service Account Workspace Member endpoint, `POST /v1/organizations/workspaces/{workspace_id}/service_accounts`. The role has two effects. It determines what the service account can do in that workspace, and it determines which workspace-scoped permissions the account can be granted when it authenticates through federation. Hannah therefore chooses among `workspace_admin`, `workspace_developer`, `workspace_restricted_developer` and `workspace_user` with both effects in mind. She sends her choice with the pipeline's `service_account_id`, using an OAuth access token with the `org:admin` scope, since Admin API keys are refused.